**Q: Suppose my CRM has two contacts with my prospect's name. My understanding is that prospect intake in Claude for Financial Advisors stops and asks me instead of picking one. Is that so?**

Yes. Under the prospect-intake skill, if a CRM search turns up more than one matching contact or opportunity, Claude must not pull from or attach to any of them until you confirm which is correct. The rule is "never proceed on a name match alone." A similar check applies to everything the search finds in connected tools. Claude is told to show you what matched, such as file names, email subjects and the CRM record, before reading any of it, and to confirm which items are really the prospect's before pulling content from them.